Professor Adeyemi consults on IP questions and files the occasional friend-of-the-court brief. She is not at a firm, a company or a clinic, and every choice on the setup list looks wrong.

The cold-start-interview skill of the ip-legal plugin, in Anthropic's claude-for-legal repository, covers practices that fit none of its standard settings. Its examples include international arbitration, public international law, amicus-only, academic consulting, pro bono panel, tribal court, military justice and maritime. It tells Claude to invite a description in the user's own words: what they do, who for, which jurisdictions and forums, and what the work looks like. Claude is then to build the practice profile from that description and flag which template fields were filled, adapted, or left empty because they don't apply. The skill gives its reason: "A profile built from a forced fit is worse than a sparse profile built from what's actually true."